**Where a demand letter's deadline, header and signature block come from**

A demand letter's compliance deadline, its signature block, whether it carries a `Without prejudice` header, how it words the consequences, and which verbs set its tone all need a basis. For letters drafted with Anthropic's litigation-legal plugin, that basis is the user's matter-level posture answers on tone, response window, marking and signer. Claude confirms those answers before the pre-draft checklist, following the `demand-draft` skill published in the claude-for-legal repository.